**Q: My agent sits idle every time one of my tools takes a while to finish. Is there any way for Claude to get on with something else in the meantime?**

Yes. Anthropic announced async tools for the Claude API to handle this case. With async tools, your app can tell Claude that a tool it called is still running and deliver the result later. Claude then keeps working while it waits, instead of stopping for each tool until the answer comes back.

The feature works with Claude Opus 4.8 and newer models. It is generally available on the Messages API and in public beta on Claude Managed Agents. Batch requests can't use it, and it isn't available to some organizations and platforms.